Claude Data, the feature in which Claude writes queries against connected company data and builds dashboards and other formats, is available on five plans: Pro, Max, Ultra, Team, and Enterprise. Two of its features are in beta. One is certified queries, the official queries a data team has approved. The other is live sharing, which lets people in an organization see results from the sharer's data connections.